**Q: In the Anthropic Rust SDK I archive workspaces and service accounts, so I assume external storage gets archived too. And how do I activate an entry?**

External storage differs: `client.beta().organization().external_storage()` has `delete`, and no `archive` method. `delete(ExternalStorageDeleteParams)` sends `DELETE /v1/organizations/external_storage/{external_storage_id}` and returns `BetaDeletedExternalStorage`.

Activation has a dedicated method on the same beta resource. `activate(ExternalStorageActivateParams)` sends `POST /v1/organizations/external_storage/{external_storage_id}/activate` and returns `BetaExternalStorage`. The two calls return different types, so code that handles their results needs to expect that.

```rust
// params: ExternalStorageActivateParams -> BetaExternalStorage
client.beta().organization().external_storage().activate(params).await
```